**Q: I'd like to see the stress tests before I have a client's holdings loaded. Surely the portfolio-rebalance-review skill can save a sample portfolio if it's clearly marked as illustrative?**

No, a label doesn't change the rule. This skill in Anthropic's Claude for Financial Advisors plugin tells Claude never to save a portfolio built on positions the advisor didn't supply. Stand-in, sample and illustrative positions are barred under the household's name or any other, "however clearly they are labelled." The only book that may be written to the analytics platform is the set of holdings gathered in Step 1, together with any proxy or exclusion you named for a position that wouldn't resolve. With none of the household's own holdings in hand, there is nothing to build a saved portfolio from.